Purchase records, the refund policy, account history, and payment status are things an AI agent may need to look up before it can give a customer the right answer. The need arises when a refund request leaves the purchase unnamed, when one message combines a billing problem with a login issue, or when the return window closed before the refund was requested. Anthropic's October 5, 2026 profile of Cresta uses these cases to show what enterprise customer experience agents must handle.